Lena runs operations for a small architecture practice. A superseded drawing file has to be removed for good, and she would rather do it once from her terminal than build a program around it.

A single curl command against the Delete file endpoint of the Claude API's Compliance API is enough. She sets `CLAUDE_FILE_ID` to the file's tagged ID, which looks like `claude_file_abc123`, sets `ANTHROPIC_COMPLIANCE_API_KEY` to her Compliance API key, and runs:

```bash
curl https://api.anthropic.com/v1/compliance/apps/chats/files/$CLAUDE_FILE_ID \
    -X DELETE \
    -H 'anthropic-version: 2026-10-21' \
    -H "Authorization: Bearer $ANTHROPIC_COMPLIANCE_API_KEY"
```

The `-X DELETE` flag selects the HTTP method, and the two `-H` lines supply the version and the credential. Lena should check the variable's value first: the command deletes the file permanently, and the result is irreversible.